The PopHIVE Public Health Data plugin, according to its own listing in the Claude marketplace, provides "comprehensive access to PopHIVE's public health datasets from Yale School of Public Health." The word "comprehensive" is the listing's description of the plugin's reach. Yale School of Public Health is the institution that the listing names as the origin of the PopHIVE datasets.